**Q: My platform doesn't track site traffic, and one ad channel reports no revenue. Returning 0 to the commerce-agents merchant agent seems simplest. Fine?**

A: No. The backends guide in Anthropic's commerce-agents repository says never to return a stand-in zero for a figure your platform cannot supply. Return `None` and say why in a short note. How that looks depends on the record:

- In the business snapshot, use `None` for traffic, conversion rate or average order value that you lack, with a note saying which.
- For a metric series, return an empty series with a note explaining why.
- On a campaign, use `None` for spend or revenue that the channel does not report.

Your missing traffic is a `None` in the snapshot, and the channel's revenue is a `None` on the campaign.